For every Microsoft Purview label that the Compliance API reports on a file, four questions have a field. When was it applied, according to the file? `set_at`, in UTC to the whole second, null or absent if no readable time is given. Does the file claim the label encrypts it? `has_protection`, null or absent if it doesn't say. Which Microsoft Entra tenant owns it? `entra_tenant_id`, a lowercase GUID, missing unless exactly one tenant GUID is named. Which label is it? `label_id`, also a lowercase GUID.